Three weeks into a new job, a clinical data manager is still learning the Medidata software that his team relies on. His questions come up in the middle of other work, and he would like to ask them directly instead of hunting through documentation pages one at a time.

Platform Help is meant for that kind of question. It is one of the two sets of tools in Medidata's MCP, which appears as the Medidata plugin in the Claude marketplace on claude.com. Platform Help lets users query Medidata's platform documentation for answers about Medidata products, and the listing names Rave EDC, Data Connect, and Clinical Data Studio as examples. A question about Rave EDC on Monday and one about Data Connect on Tuesday both go to the same tool. He can add the plugin from its marketplace page through the "Add to Claude" link.